A developer building a travel assistant in Go notices halfway through a conversation that the answers need more room. His habit is to discard the runner, build a new one with a larger token limit and copy the history across.

That is unnecessary with the Anthropic Go SDK's tool runner, the helper that loops between Claude and his tools. Its `Params` field is exported, so he can change parameters directly in the middle of a conversation:

```go
runner.Params.MaxTokens = 2048
runner.Params.MaxIterations = 10
```

The first line raises the token limit, and the second caps the number of API calls at 10.

Two fields are exceptions. `System` and `Tools` cannot change during a run unless `DisableThread` is set. By default the runner keeps its conversation in a message thread, and `DisableThread` is chosen when the runner is created.